A request to Claude Opus 5 sets `thinking.type` to `"disabled"`, keeps effort at `high` or lower as that model requires, and still gets a 400 error from the Messages API. One possible cause is another feature in the same request that can't coexist with thinking off. Thinking block clearing is such a feature: combining it with a setting that turns off thinking makes the request fail with a 400 status.